**Unlisted tools in outreach-composer**

Outreach-composer, in Anthropic's small-business plugin, describes its named connectors as "the tested paths, not a wall." If the owner wants the flow to use a tool that isn't connected or listed, Claude is told to offer `build-connector`. That skill checks the connector directory first and otherwise connects through Zapier, never hand-building against a raw API. Once connected, the tool joins outreach-composer like any other optional connector, under the same approval gates.